**Q: I'm building a chat UI on Claude Managed Agents with async tools. If the user types something while a tool is still running, do I queue it until the call finishes?**

Don't queue it. Async tools let the agent keep working and answer messages while tool calls run, so a chat client should send each user message at once with `events.send` (`client.beta.sessions.events.send` in the Python SDK), even when calls are still open.

Structure matters here as well. Read the user's input outside the loop that reads the session's event stream. If that loop pauses to wait for typing, it isn't reading events, and tool calls that arrive in the meantime go unanswered until it resumes.